**Which account ID is Anthropic's?**

*The AWS KMS wizard has an "Other AWS accounts" box. For vendors I normally enter their account number there. What do I type so Claude Platform on AWS can use my key?*

Nothing. For customer-managed encryption keys (CMEK) on Claude Platform on AWS, access comes from your key policy, which grants it to the AWS service principal `aws-external-anthropic.amazonaws.com`. In **Define key usage permissions**, select no key users, add nothing under **Other AWS accounts**, and click **Next**.

The following step, **Edit key policy**, is where your policy goes in. Click **Edit** and replace the entire policy with yours rather than merging the two, then click **Next**. On **Review**, click **Finish**. Use only that published service principal name, never one that someone sends by email or chat.